A thinking budget that exceeds `max_tokens` is valid on Claude Platform under one condition: the deprecated extended thinking mode is interleaved, so Claude thinks between tool calls through the `interleaved-thinking-2025-05-14` beta. One budget is then shared by every thinking block in a single assistant turn. The model's context window becomes the upper limit, and going past it produces a 400 error. These are the rules for `budget_tokens` under interleaving.